When a usage limit resets too far in the future, waiting is not the only option for Claude Code's unattended retry mode (`CLAUDE_CODE_RETRY_WATCHDOG`). Release 2.1.301 gave that mode a way to end the request at the limit instead of holding it until the reset. The environment variable introduced for this purpose is named `CLAUDE_CODE_RETRY_WATCHDOG_MAX_USAGE_LIMIT_WAIT_MS`.